**Claude Opus 4.8 reasoning carries over, Claude Opus 5 reasoning does not**

Two Claude API conversations are handed to the same model. The one that started on Claude Opus 4.8 keeps its `thinking` blocks. The one that started on Claude Opus 5 has them dropped as `model_binding_mismatch`, though the request returns 200 in either `prefix_mismatch_behavior` mode. The same drop would hit blocks from Claude Opus 5.5 or any Claude Fable or Claude Mythos model, while blocks from Claude Sonnet 5, Claude Haiku 4.5, earlier models and Claude Haiku 5.5 would be read. This is the reading set of Claude Sonnet 5.5.